A zoo's IT technician discovered that Claude's connection to the animal-feed ordering app was configured with the identifier of a different link. The value is edited, and the technician wants a checklist of what to request before rolling it out.

Getting credentials for the correct Claude Enterprise MCP tunnel has two parts.

**Connect token.** If the install's connect token is already on the correct tunnel's page, nothing is needed. Otherwise an Owner provides one there, and the technician stores it.

**Trust in the certificate authority (CA).** The correct tunnel has to trust the install's CA, and the steps depend on where it came from. If the zoo supplied the CA or the server certificate, an Owner looks for the CA on the tunnel's page. If the setup component created the CA, it needs room under the tunnel maximums plus a setup token on the correct tunnel.